**Q: Can I make the prompt cache last longer in the Claude Agent SDK, and is there a catch?**

Yes. Set the `ENABLE_PROMPT_CACHING_1H` environment variable to request a 1-hour TTL (time to live) on cache writes. You can pass it through `options.env` or export it in your shell or container:

```bash
export ENABLE_PROMPT_CACHING_1H=1
```

The variable asks for one hour on every request in both TTL buckets: the main conversation, and everything outside it, such as subagents. Per-bucket controls such as `CLAUDE_CODE_PROMPT_CACHE_TTL` take precedence when set.

The catch is price. Cache writes with a 1-hour TTL are billed at a higher rate than 5-minute writes, so you trade higher write cost for more cache reads. It fits repeated sessions separated by more than 5 minutes.